**Q: No "Connect tokens" section on our MCP tunnel's page in claude.ai (Claude Enterprise). Broken UI?**

A: That missing section is one of the signs of a research preview tunnel. Any of these on an existing tunnel's page identifies one:

- a **Beta** badge
- the label **Beta token**
- no **Connect tokens** section

If your tunnel matches, read Anthropic's guidance on upgrading from research preview before you try to replace its connect token (the credential that the tunnel client reads at startup). There is one exception to that order: if the token leaked, follow the procedure for responding to a leaked credential instead, which applies to research preview tunnels as well.